An agent that tidies up a team's issue tracker sometimes stops midway. The Ruby app shows nothing, so nobody can tell which action it was attempting or whether it is waiting for someone.

In Claude Managed Agents, tool calls appear in the session's event stream as `:"agent.tool_use"` or `:"agent.mcp_tool_use"` events, the second for tools on an MCP server. The tool's name is in `event.name`. If `event.evaluated_permission == :ask`, the call is paused for your decision. That happens under the `always_ask` permission policy, or under `auto` when no determination was made.

```ruby
stream = client.beta.sessions.events.stream_events(session.id)

stream.each do |event|
  case event.type
  in :"agent.tool_use" | :"agent.mcp_tool_use"
    puts "\n[Using tool: #{event.name}]"
    puts "Waiting for a decision" if event.evaluated_permission == :ask
  else
    # ignore other event types
  end
end
```

The app answers a paused call by sending a `user.tool_confirmation` event.